Two files make up a finished initiation of coverage. The written report is a DOCX named `[Company]_Initiation_Report_[Date].docx`, and the financial model is an XLS deliverable named `[Company]_Financial_Model_[Date].xlsx`. Confirming that each file exists and carries its proper name is the job of the Deliverables Checklist, one part of the Quality Control Checklist for Initiation Reports in the initiating-coverage skill of Anthropic's anthropics/financial-services GitHub repository.